**Q: So I sent a demand letter that I drafted with `/demand-draft` in the litigation-legal plugin, and of course I now want to revise a paragraph. What happens to the file for the one I already sent?**

It stays as it is. The `/demand-draft` skill in Anthropic's claude-for-legal repository tells Claude: "Never overwrite a draft that has been sent." A revision made after sending is saved as a new version, such as `draft-v2.docx`, following the skill's `draft-v[N].docx` naming pattern in the demand's folder under `demand-letters/[slug]/`. The reason the skill gives is that the history of sent versions is itself the record of what the counterparty received. Overwriting the sent file would erase the text that the other side actually has.